"Paging won't make machines exist" is why a cloud provider running out of a machine type, known as a stockout, warrants just a ping in business hours and a status update in Anthropic's anthropics/oncall-kit. Page-severity, as set by `ONCALL.md`, applies when every CI runner class is down or when queue age is blocking every merge. Both rules sit under Escalation in the kit's fictional runner-infra triage reference.